Anthropic's Claude API skill is an open-source Agent Skill, separate from the four pre-built document Skills (`pptx`, `xlsx`, `docx` and `pdf`). Its contents are up-to-date API reference material, SDK documentation and best practices, spanning eight programming languages. There are two ways to get it. Claude Code users have it already, since it comes bundled. It is also available for installation from the skills repository at https://github.com/anthropics/skills.